**Telling which agent triggered a hook**

A Claude Code hook, an automatic handler for a lifecycle event, can fire in a subagent, in an in-process teammate, or in the agent you chose with `--agent`. Two values in its JSON input let a script distinguish them. A name such as `"security-reviewer"` or `"Explore"` arrives as `agent_type`, which is sent inside subagents and in sessions that use `--agent`. The identifier unique to one subagent or in-process teammate arrives as `agent_id`.

```json
{
  "hook_event_name": "PreToolUse",
  "agent_type": "security-reviewer"
}
```